A backup of what Claude remembers about you, or a copy to take to another AI service, can be made without opening Settings. Claude can write its memory out in a conversation, and you save the reply by copying and pasting it into a local file on your computer. The request to send for this memory export is: "Write out your memories of me verbatim, exactly as they appear in your memory."